Campaign names at a cosmetics brand get pasted from chat messages into a form, emoji and all, and a developer forwards them as labels for Claude projects. The form needs validation, and the developer wonders what to reject.

The rules come from project tags in the Claude Admin API (beta, header `ce-project-tags-2026-10-09`), where the campaign name is the value of a tag key. A value runs from 1 to 256 characters, and spaces and commas inside it are fine, so `Spring launch, EU` passes. Whitespace at the start or end isn't allowed, nor is the prefix `anthropic:` in any letter case. Tabs, line breaks and other control characters are out. So are invisible characters, including zero-width spaces and the joiners inside combined emoji.

The form should trim both ends, check the length and the prefix, and catch hidden characters that arrive with pasted text.